**Thinking on the Claude API**

Thinking is the reasoning that a Claude model, such as Opus 5.5, Sonnet 5.5 or Haiku 5.5, writes before and between its answers and tool calls. Much of a model's capability comes from it. Turning thinking off makes sense only when speed matters more than accuracy, and the options differ by model: Haiku 5.5 can disable it, while the lowest setting on Sonnet 5.5 only removes the up-front portion. Both of those settings work only at `high` effort or below.